How much can Anthropic do with a key supplied through Claude's customer-managed encryption keys (CMEK) on AWS KMS? The standard policy lets it encrypt, decrypt and describe the key, and grants it nothing further, while the customer's account root (`arn:aws:iam::<AWS_ACCOUNT_ID>:root`) holds `kms:*`. A role ARN sent over chat or email must not be used; the policy takes only the ARN published in Anthropic's documentation. The principal for `kms:Encrypt`, `kms:Decrypt` and `kms:DescribeKey` is `arn:aws:iam::915198916910:role/anthropic-cmek-client-us`.